**`footerLinksRegexes`**

`footerLinksRegexes` is a Claude Code setting that makes issue or review IDs in output into clickable links below the input box. Its scope is `User or managed`: it can go in `~/.claude/settings.json` or in the settings an organization deploys. The project file `.claude/settings.json` and the local file `.claude/settings.local.json` are outside its scope.